# The Life of a Custom Agent Skill, from Directory to Messages API Request

On Claude Platform, an Agent Skill packages instructions, scripts and resources in an organized folder. A custom Skill begins as a directory called a bundle. Its top level holds a `SKILL.md` file whose YAML frontmatter declares `name` and `description`, and any supporting scripts or resources sit alongside it. Uploading the bundle makes the Skill available in the workspace.

The `name` field is tightly constrained. It accepts lowercase letters, numbers and hyphens only, up to 64 characters, with no XML tags and neither of the reserved words `anthropic` and `claude`. A value such as `regional-sales-metrics` qualifies, while `Regional_Sales` breaks the character rule.

A second label, `display_name`, is optional at creation. When it is left out, it derives from the `SKILL.md` `name`. An explicit value may run to 255 characters and need not be unique in the workspace.

Requests refer to the Skill by `skill_id`. Skills run through the code execution tool, and one request can combine several of them in the `container` parameter. This Python SDK call pairs a custom Skill with Anthropic's `xlsx` and `pptx` Skills:

```python
client = anthropic.Anthropic()

response = client.messages.create(
    model="claude-opus-5-6",
    max_tokens=4096,
    container={
        "skills": [
            {"type": "anthropic", "skill_id": "xlsx", "version": "latest"},
            {"type": "anthropic", "skill_id": "pptx", "version": "latest"},
            {
                "type": "custom",
                "skill_id": "skill_01AbCdEfGhIjKlMnOpQrStUv",
                "version": "latest",
            },
        ]
    },
    messages=[
        {"role": "user", "content": "Analyze sales data and create a presentation"}
    ],
    tools=[{"type": "code_execution_20250825", "name": "code_execution"}],
)
```

Each entry in `skills` carries `type`, `skill_id` and `version`, whether Anthropic manages the Skill or you uploaded it.